According to its Claude marketplace listing, the Guardz plugin supports both analysis and writing. For analysis, it helps users identify which clients need attention and spot security risks that recur. For writing, it helps them draft three kinds of document: client updates, incident recaps and quarterly business reviews. The listing says that this work uses live Guardz findings.